A musician asks Claude for generated visuals for an album launch and supplies one loose idea, "tides at night." He wonders how literally it will be taken and how much of the result will be adjustable settings. The algorithmic-art skill in Anthropic's anthropics/skills repository speaks to both points.

On the first, it tells Claude to take the user's input or instructions into account and use them as a foundation, but says the input "should not constrain creative freedom." From that foundation Claude creates an algorithmic philosophy, meaning a generative aesthetic movement described in writing.

On the second, the skill gives a ratio for the code that expresses the philosophy: p5.js sketches that are "90% algorithmic generation, 10% essential parameters." Most of the piece is meant to come from the algorithm, with parameters limited to the essential ones.